To have Anthropic send a signed request to an HTTPS URL whenever a subscribed event occurs, with the endpoint belonging to the organization rather than to a single workspace, a Terraform user declares an organization webhook endpoint. The Anthropic Terraform provider (`anthropics/anthropic`) manages this kind of endpoint through the resource type named `anthropic_beta_organization_webhook`.